After a month of testing, a wedding-planning startup has piles of trial conversations with its assistant mixed in with real ones. The developer wants a cleanup script that pages through them all, inspects each, and removes the junk. In Claude Managed Agents (beta) these conversations are sessions, and six endpoints manage them:

- `GET /v1/sessions` (ListSessions, paginated)
- `POST /v1/sessions` (CreateSession)
- `GET /v1/sessions/{session_id}` (GetSession)
- `POST /v1/sessions/{session_id}` (UpdateSession)
- `DELETE /v1/sessions/{session_id}` (DeleteSession)
- `POST /v1/sessions/{session_id}/archive` (ArchiveSession)

The script walks the pages of ListSessions, calls GetSession for details, and then deletes or archives. Sessions support both operations, unlike agents (the saved configurations that sessions require), which can only be archived. In Go the methods include `client.Beta.Sessions.List`, `Get`, `Delete` and `Archive`. Raw HTTP needs `anthropic-beta: managed-agents-2026-04-01`.